**I thought `EnvironmentWorker` was only for daemons that never exit. Is a short-lived process per session out of the question?**

That describes just one of its two methods. In the Python, TypeScript and Go SDKs for self-hosted Claude Managed Agents (beta), `run()` (`Run()` in Go) is the daemon style: it continues indefinitely and picks up sessions as they arrive.

The short-lived style is `handle_item()`, spelled `handleItem()` in TypeScript and `HandleItem()` in Go. It handles exactly one work item, and a poller must have claimed that item beforehand. The poller can be the CLI command `ant beta:worker poll --on-work` or code that you wrote. Once the worker finishes with the item's session, the method returns, and your process is free to exit.